**Pull request: expose the Claude support chatbot as an HTTP service (Python)**

*Why this change*

Our chatbot for Acme Insurance can currently be reached only from a Streamlit app, a Python framework that draws the chat page and calls our code as ordinary functions:

```python
chatbot = ChatBot(st.session_state)
full_response = chatbot.process_user_input(user_msg)
```

`ChatBot` is our own class, and `process_user_input` takes the customer's message and gives back Claude's reply. Functions callable inside Streamlit served us for test deployments. Running Claude as a real-time support chatbot requires an API service.

*What this pull request does*

It covers the first of two steps: a simple API wrapper around the existing code, turning it into an HTTP service. The second step, the web interface, follows in a later pull request.

- **Framework.** We chose FastAPI. Flask is an equally valid example of a framework for this wrapper.
- **Contract.** The service accepts the user input and returns the Assistant response in its entirety.
- **Caching.** A cache is included, because caching can improve response times and reduce unnecessary API calls.

*Left for follow-up*

A service like this one could have three characteristics: Server-Sent Events (SSE), caching and context retention. Only caching is in this change. SSE, which streams responses from server to client in real time, and context retention, which maintains a conversation when the user navigates away and returns, each get their own ticket.

*Reviewer focus*

Please check that nothing in the wrapper still depends on `st.session_state`, since requests will no longer come from the Streamlit page.